The finance manager at a software start-up asks Oliver why the company's support agent costs what it does and whether he can cut the bill this week. His team is still reshaping the agent and rewriting its skills.

Anthropic's single-agent-loop-kit has a command for the question in Step 5, Upkeep:

```
/claude-api cost-optimize
```

It profiles where the tokens go and proposes savings one change at a time. Timing matters, however: the kit says to run it once the design has stopped moving, and it puts the order in a heading, "Tune, then trim cost". Oliver's honest answer is therefore not yet. The team finishes reshaping and tuning the agent first, and then runs the command and works through its proposals.